**Deciding what to put in a custom category file**

The tech stack, regulatory requirements and vulnerabilities specific to a business domain each suggest a type of category worth writing. Checks on the stack are called technology-specific, those drawn from regulation are compliance-focused, and those tied to the domain come under business logic. This three-way suggestion appears in the documentation for custom security scan instructions in the Claude Code Security Reviewer GitHub Action (anthropics/claude-code-security-review).